# Retention and the timestamps of a local session

The Claude Compliance API describes the time span of a local session through its inference calls. Two fields mark the ends of the span, both RFC 3339 timestamps in UTC: `created_at` is the time of the first retained inference call, and `updated_at` is the time of the last retained one. `updated_at` is always at or after `created_at`.

The word "retained" matters because each session belongs to a child organization with a retention boundary, and calls older than that boundary are no longer reflected. When a session's activity straddles the boundary, `created_at` reports the earliest call that survives. That time falls strictly after the boundary and is never the boundary itself.

Retention affects the other end differently. It removes only the oldest calls, so `updated_at` stays unaffected until the whole session has aged out. Once every call has aged out, `GET /v1/compliance/apps/sessions/local/{local_session_id}` returns 404, because retention is enforced at the moment the response is served.

The precision of `updated_at` also depends on where it is read. On the endpoint that lists local sessions it is a lower bound: for a session still active at a page boundary, or at the upper end of a `created_at` window, it can momentarily lag the true last activity. Retrieving the session, or its messages, reflects the exact latest retained call. The exception is a session with `truncated` set to true, meaning that it has more than the 100,000 inference calls the service can return for one session. For such a session `updated_at` is a lower bound.